**Q: My Mac hasn't been moved to the version 27 betas yet. Can I still try the Swift package that puts Claude behind `LanguageModelSession`?**

Claude for Foundation Models requires the version 27 releases. On the OS side that means iOS 27, macOS 27, visionOS 27 or watchOS 27, and the build tool is Xcode 27. Every one of those is in beta. The reason for the requirement is the framework itself: those OS releases ship the Foundation Models framework version that supports server-side language models, and Claude plugs in as one. Keep in mind that the package carries the beta label too, and its APIs might change during the beta period.